**Questions about presence and absence in the Claude beta Messages API**

In several parts of the beta Messages API, the meaning depends on whether something is included or left out.

*What happens when keys are left out of `BetaImageTransformationsParam`?*
This object controls how the server transforms an image before the model observes it. A key names a condition that the server transforms images for, and the key's value picks the transformation. Conditions with no key keep their default behavior. Sending `{}` is equivalent to not sending the field at all.

*Are all tokens in `usage.iterations` included in the top-level `usage` fields?*
No. The `usage.iterations` array lists token usage for each iteration, and one kind of entry, `compaction`, reports on the server-side request that summarizes a context being closed. The tokens of that entry are excluded from the top-level `usage` fields.

*How does a response show that a fallback model answered?*
Server-side fallback retries a request on a substitute model when the requested model declines for policy reasons. The presence of a `BetaFallbackMessageIterationUsage` entry in `usage.iterations` is the signal that a fallback model served the response.

*Does every iteration of a fallback request get the fallback type?*
It does not. `BetaFallbackMessageIterationUsage` reports usage for the fallback-model attempt. It takes the place of `message` on the iteration that completed the returned message, when that message is the output of a fallback hop (one step in the chain of substitute models). A hop that declined is reported as a `message` entry, and so are the tool-loop iterations that the serving hop ran earlier.